Commands that Claude asks your application to run should not inherit the Anthropic API key and tokens. The example Python session for the Claude API bash tool removes them at the moment the shell starts. It drops `ANTHROPIC_API_KEY`, `ANTHROPIC_AUTH_TOKEN` and `ANTHROPIC_IDENTITY_TOKEN` by starting bash through `/usr/bin/env` with a `-u` flag before each name, which amounts to this command line:

```text
/usr/bin/env -u ANTHROPIC_API_KEY -u ANTHROPIC_AUTH_TOKEN -u ANTHROPIC_IDENTITY_TOKEN /bin/bash
```